Roughly one in five people at Anthropic's small business workshops arrived already working as a consultant or educator for other small businesses. By the time Lina Ochman, Head of U.S. SMB at Anthropic, wrote about it on September 10, 2026, several owners who attended had taken up that role as well. She offered the figure while explaining that owners want to learn from their peers, one of her lessons from the Claude SMB Tour.